**Q: I'm new to month-end work. Is there anything Anthropic's close-management skill wants done before the month has even ended?**

Seven tasks make up the pre-close phase of the checklist in the close-management skill, part of the finance plugin in Anthropic's knowledge-work-plugins repository. They run in the last 2-3 business days of the month:

- Send the close calendar and deadline reminders to all contributors.
- Confirm cut-off procedures with accounts payable (AP), accounts receivable (AR), payroll and treasury.
- Verify that all sub-systems (ERP, payroll, banking) are processing normally.
- Complete a preliminary bank reconciliation covering all but last-day activity.
- Review open purchase orders for potential accrual needs.
- Confirm that the payroll processing schedule aligns with the close timeline.
- Collect information for any known unusual transactions.